**payroll-prep without a payroll connector**

The payroll-prep skill in Anthropic's small-business plugin works when neither Gusto nor QuickBooks Payroll is connected. It accepts an uploaded spreadsheet or CSV and describes this as a fully supported path. A paper timesheet photographed at the end of the week, which the skill notes many small crews still use, works too. A validated run sheet that the owner keys into their payroll provider counts as a complete outcome.